**Q: Beyond creating one, what can I do with a Managed Agents memory store? Can I filter the list by date?**

Memory stores in Claude Managed Agents (public beta) are workspace-scoped collections of text documents that persist across sessions. In addition to `create`, they support five operations: `retrieve`, `update`, `list`, `delete` and `archive`. In the Python SDK these live under `client.beta.memory_stores`.

Date filtering is available on `list` through `created_at_gte` and `created_at_lte`, which set lower and upper bounds on creation time. A third filter, `include_archived`, covers archived stores. `archive` and `delete` are separate operations: an archived store still exists and can be deleted later, and archiving can't be undone.